**Custom role changes and when they take effect (Claude Enterprise)**

Changes to a custom role in a Claude Enterprise organization aren't guaranteed to apply instantly. After an admin clicks "Save" under Organization settings > Roles, the update may take up to 15 minutes to take effect. Members affected by the change may also need to refresh their browser before they see the updated access.